**Q: If I swap the in-memory `ChatStore` in the Claude Agent SDK Simple Chat App for a database, agent conversations will pick up where they left off after a restart, right?**

The database alone won't do that. Replacing `ChatStore`, the demo's in-memory chat storage, keeps your chats from being lost. The Claude Agent SDK, however, maintains its own internal state for multi-turn conversations, and that state must be synced with your storage.

For Agent Sessions to persist across server restarts, you need to persist the SDK's conversation transcripts and restore them afterward. This is called transcript syncing, and the Simple Chat App lists it as a production consideration separate from persistent storage. In an app modeled on the demo, doing it is your job as the developer.